Adaptive thinking should not be confused with extended thinking, although both are Claude thinking modes. With adaptive thinking, the model chooses how much to think, and the effort parameter steers that choice. Claude Opus 5.5 is one model that works this way. Extended thinking is the manual mode on earlier Claude models, and the name tied to it is `budget_tokens`. The first mode is model-decided and the second is manual.